**Talk notes: four available models and one research preview**

*Opening point.* Claude fast mode is a faster inference configuration for the same model, with up to 2.5x the output tokens per second at premium pricing. It covers five models and carries one of two statuses, available or research preview.

*The available group.* Claude Fable 5.2, Claude Mythos 5.2, Claude Opus 5.6 and Claude Opus 5.5 are available on the platforms that support them. Stress to the audience that "available" is read per platform: none of the five fast mode models is supported everywhere.

*The preview model.* Claude Opus 5 is the only research preview, and three things set it apart:

- Access starts with contacting the account manager.
- It appears on the Claude API alone, in the Messages API and in Managed Agents.
- Its Messages API requests need the `fast-mode-2026-02-01` beta header.

*Aside on beta headers.* A beta header lets a request use experimental features and new model capabilities before they join the standard API. `fast-mode-2026-02-01` is the only one required for fast mode, and the requirement is tied to one pairing, the Messages API with Claude Opus 5. Managed Agents has no required fast mode header listed, and neither do the four available models.

*Expected audience question: how is data handled?* Fast mode is HIPAA eligible. It is also eligible for zero data retention, with restrictions that apply to Covered Models. The single endpoint named for this data handling is `/v1/messages` with `speed: "fast"`.

*Takeaway slide.* Check the model's status first, then the platform, then whether the API and model pairing needs the header.